**`text` block or progress update: length decides on Claude Opus 5.6**

`text` blocks in a Claude Opus 5.6 response keep the text between tool calls only when it runs a sentence or two. Anything longer is a progress update. The Messages API returns `thinking` blocks empty by default for Claude Opus 5.6, and that default conceals two things: the progress updates and the model's reasoning.